**Q: I need about 200K tokens out of one generation. Which Claude models can do that, and does Fable 5.2 count?**

A 200K output needs the extended output beta, which works in batches and raises the maximum from 128K to 300K tokens. It does so for nine models: Claude Opus 5.5, Opus 5, Opus 4.8, Opus 4.7, Opus 4.6, Sonnet 5.5, Sonnet 5, Sonnet 4.6 and Haiku 5.5. Without the beta, each of them tops out at 128K.

Claude Fable 5.2 isn't among them. Fable 5.2, 5.1 and 5 and Mythos 5.2, 5.1 and 5 have a 128K maximum, and no batches beta ceiling is listed for them, so plan on 128K. Thinking counts toward `max_tokens` along with the text, so leave room for both.